**Why the person on shift is not named to the customer**

Nobody controls where a name travels after it appears in a document that leaves the building. A customer reading an 8D report has to learn that there was a work-instruction gap and that it is now closed, which requires no operator's or technician's name. For these reasons a line like "Held at cell B by R. Nunes" becomes "Held at the cell". Removing personnel names is the default in the redaction pass of the root-cause-capa skill, part of Anthropic's Claude for Manufacturing plugin.